**Q: What does "prompt caching" actually do for Claude? I keep seeing the term, and I'm new to building on it.**

Prompt caching is a Claude feature that reuses computational work from previous requests. Each time you send Claude a message, it processes your input before it writes anything. Normally that processing is thrown away once the response is sent. With prompt caching, Claude saves the work and reuses it when the content appears again in a later request.

You get two results: Claude's responses arrive faster, and the cost of text generation goes down. There are limits. The reuse depends on sending exactly the same content again, and the Claude Academy course "Claude with Google Cloud's Vertex AI" gives the cache a lifespan of 5 minutes.